**Worked example: a help library kept in an outside CMS**

Suppose a support team writes all of its help articles in its own content management system (CMS) and treats that system as the source of truth. It wants Zoom Virtual Agent to answer from the same material. The partner-built Zoom plugin in the GitHub repository anthropics/knowledge-work-plugins covers this under the name "Virtual Agent Knowledge Base Sync Pipeline", a use case intended for knowledge content that lives outside Zoom yet must stay in sync for Virtual Agent responses.

The team checks its situation against the use case's listed triggers. Its knowledge base is in another CMS, which matches one trigger. It also finds that web sync alone cannot handle its content structure, a second match. And because its articles keep changing, it needs repeatable ingestion and update automation, which is the third.

Once a sync mode has been decided and an OAuth app configured, the content starts to move. The pipeline pulls articles out of the CMS and converts them to the KB article schema. Articles, tags and categories are then upserted, that is, added or updated, in the Virtual Agent knowledge base.

Later the team retires some articles in its CMS. The pipeline's closing steps deal with this: stale entries are reconciled and sync errors are monitored. The final step is to re-run the sync on the release cadence, so the team schedules it accordingly.